`zTscoder.exe` is the encoder process that Zoom uses to convert a local recording to MP4, according to the Windows Meeting SDK guide in the partner-built Zoom plugin. The conversion takes place after the app calls `StopRecording()` on the recording controller. An app can monitor this process to know when the recording is ready. The guide's code holds the name as a wide string:

```cpp
const std::wstring encoderProcess = L"zTscoder.exe";
```